The HubSpot integration for Claude, listed in the Claude marketplace, gives users both search and update access to HubSpot records from inside Claude. The record types that its listing names are contacts, companies, deals, tickets and campaigns, followed by "and more." All of this is described as happening without leaving Claude, so a user can find a deal or a ticket and change it in the same place.